**Q: Run ended with `program_error`, but I suspect our MCP server was the real culprit. How do I check?**

Look at the streams of the run's threads. In Claude Managed Agents (beta), a failure of something the session depends on (the model, an MCP server or credentials) is reported as `session.error` on the failing thread's stream. Threads belonging to the dynamic workflow run carry its `workflow_run_id`, so you can find and read them.

The error type can't settle it, because `program_error` doesn't say whether the workflow's own code or a dependency failed. A `session.error` also doesn't end a run by itself. The run ends with `program_error` only if the failure makes one of its threads fail and the workflow lets that end the run.